**I'm new to this. My External Storage was never even attached, but deleting it fails with `external_storage_in_workspace_policy`. I thought unused storage could always be deleted?**

Being unattached isn't enough when a policy refers to the storage. The Claude API's beta Delete External Storage endpoint returns `external_storage_in_workspace_policy` (HTTP 400, in `error.details.error_code`) when an Enterprise Frontier Safeguards workspace policy lists that External Storage as allowed storage.

As long as the policy lists it, the storage can't be deleted. That applies even to storage that is pending configuration, available, or active but never attached, which `DELETE /v1/organizations/external_storage/{external_storage_id}` would otherwise remove at once. Retrying the same request won't help while the storage remains on the policy's list.